# Timeline: following a tag change through a sync job

Consider a developer at a Claude Enterprise organization that is eligible for tags. She runs Cowork on her own machine, which makes it a local session, and the session is outside any claude.ai project. Those conditions let her tag it. Local Claude Code sessions can be tagged under the same rules. A sync job reads sessions through the Compliance API, whose session endpoints are Enterprise-only, with some product coverage in beta.

**Monday, 09:00.** Her prompt goes out with the cost code `CC-4410`. The session's `tags` reads `{"cost_code": "CC-4410"}`.

**Monday, 11:00.** She switches to a different cost code and sends nothing further. The API still reports `CC-4410`, because `tags` holds what accompanied the latest retained Claude API call. The Activity Feed shows nothing either, as it does not record tag changes on local sessions.

**Monday, 14:00.** She sends another prompt, and that call carries the new tag. The job finds the session by polling the local session list with overlapping `updated_at.gte` windows, which is how tags are kept current.

**Monday, 14:30.** The job starts paging through the session's messages and crashes midway, saving its cursor.

**Wednesday.** Resuming with that cursor returns 400 Bad Request. Cursors expire 24 hours after a walk's first page, so the job restarts without `page` and receives a transcript that reflects the current retention boundary. Reusing the cursor on another session, or with another `order`, would have returned 400 as an invalid cursor.

**Variation.** The job would have seen `{}` in cases such as these: her latest call carried no tags or was made in a claude.ai project, or her organization was ineligible for tags or used a customer-managed encryption key.